Beyond its flow, listing, EDI and storage tools, the Celigo connector for Claude offers `install_template`, `get_schema` and `get_skill`. It also carries deletion tools, namely `delete_resource` and `delete_lookup_cache_data`. These five tools are named in the connector's listing in the Claude marketplace, where Celigo presents it for building and managing automations.